Organizers of a youth soccer league build their fixture list with a Claude assistant written in Python. Occasionally it crashes hunting for a summary that never arrived, and otherwise its history keeps growing because summaries are tacked onto the end.

Both bugs sit in the handling of an on-demand compaction response (Claude API beta, header `compact-2026-09-04`). With `summary` as the response to a request sent with `compaction={"type": "summarize"}`:

```python
if summary.stop_reason == "compaction":
    history = [{"role": "assistant", "content": summary.content}]
```

The `stop_reason` test comes before any attempt to find the `compaction` block, since a call can end without one, for example by reaching `max_tokens`. The assignment overwrites `history` because the returned message replaces every message that the request carried. When the test fails, the assistant leaves its history untouched, carries on, and requests compaction again after the next turn.